**The gateway stops seeing the team's headers**

Yuki runs the inference gateway that her company's Claude Desktop installs use to reach models. The gateway sorts traffic by a custom header carrying each department's code. In mid-October 2026, requests from updated desktops began arriving without it, and no deprecation notice appeared.

The desktops were still configured with a former key name. Claude Desktop v2.37337.1 (2026-10-13) made `inferenceGatewayHeaders` an unrecognized key, so its setting no longer applied. The replacement is `inferenceCustomHeaders`, and until that key was set, no custom inference headers were sent.

Yuki asks the device administrator to move the headers into `inferenceCustomHeaders` in the managed configuration. They also check the form of the value, since header maps written as a string or a list stopped being accepted on October 7, 2026.